A same-name tool definition change, meaning a tool's description or schema rebuilt mid-conversation under its existing name, breaks preserved thinking on Claude API models such as Claude Mythos 5.1, where later `thinking` blocks must match what was sent before. It has an append-only form only with the `inline-tools-2026-09-15` beta, in which a `tool_addition` carries the new definition. Without the beta, either keep the first-sent bytes for the life of the conversation and accept the stale definition, or offer the changed text under a new name.